Staging and production each run their own tool server for a vineyard's tasting-tour agent. A developer pointed the agent at the production server, kept the stored credential that was written for staging, and named that credential after the agent in the hope that the two would pair up. They don't.

On Claude Platform, the API pairs a vault credential with an agent's MCP server by URL alone. With the Anthropic Terraform provider (in beta), this means that the `mcp_server_url` of the `anthropic_beta_vault_credential` must be the same URL as the one in the agent's `mcp_servers` entry.

The developer needs a credential whose `mcp_server_url` is the production address and whose secret is valid for that server. Keeping the URL in a single Terraform variable that both resources read stops the two values from drifting apart.